**Q: The Claude Code plugin I'm eyeing has some very long skill files and an MCP server. Will all that text get stuffed into context on each turn?**

No. Claude Code loads the full text of a plugin's skill or agent only when that skill or agent is used. What is present on every turn is smaller: the name and description of each skill, agent, and command that Claude can invoke on its own. Those tokens still count toward your usage and take room in the context window while the plugin is enabled. MCP servers, the tool servers a plugin connects Claude Code to, follow a different rule: what they add to context per turn follows MCP tool search.